**Q: I'm new to this. My Enterprise Frontier Safeguards workspace on Claude Platform on AWS says "Not copied to your storage" next to Cases, transcripts. Do I need to contact Anthropic?**

You can fix this status yourself in the Claude Console:

1. Open the workspace's [Data retention](https://platform.claude.com/data-controls/retention) page.
2. Select your bucket under **Safety Case and Transcript storage**.
3. Click **Save**.

**Safety Case and Transcript storage** determines where Anthropic delivers Transcripts and Safety Cases for your team to read. Enterprise Frontier Safeguards (EFS, in beta) requires a bucket there, even when the Console labels the setting optional. Your Anthropic account team is the right contact for two other outcomes: **Cases, transcripts** is missing, or it shows a bucket other than the one you chose.